Every night a backup script written by a hospitality group's developer saves plugin archives into one folder, and some of them keep overwriting each other. The script keeps whatever filename the server suggests. On the Download Plugin Version Archive endpoint of Anthropic's Plugins API (Claude Enterprise only), the response body is the archive itself, with `Content-Type: application/zip`, and it arrives as an attachment. The attachment's filename is derived from the Plugin's name and is not unique, so separate downloads can share a name.

The fix is to build the filename from the IDs in the request path, `/v1/organizations/plugins/{plugin_id}/versions/{version}/content`. Combining the `plugin_id` and the `version` ID, for example as `$PLUGIN_ID-$VERSION.zip`, ties each saved file to the Plugin and Plugin Version it came from.